Two colleagues compare error screenshots in chat and assume they have separate problems, because the wording differs. Both tried to install a Claude Code plugin by its bare name.

Hana typed this inside a Claude Code session:

```text
/plugin install <name>
```

She got `Plugin "<name>" not found in any marketplace`.

Tom ran this in his shell:

```shell
claude plugin install <name>
```

He got `Plugin "<name>" not found in any configured marketplace`.

The two messages report the same situation. The install carried no `@marketplace` suffix, and none of the registered marketplaces, the catalogs Claude Code installs plugins from, has that plugin. Either of them can add the marketplace name, as in `<name>@<marketplace>`, so that Claude Code refreshes that catalog before looking the plugin up. `/plugin marketplace list` shows the marketplaces they have.